At a media startup that runs on Google Cloud, Aisha wants to see her team's vaults. She has the `gcloud` tool set up and knows her project and workspace ID, but a generic command that uses an Anthropic API key does not match her setup.

On Google Cloud (Anthropic managed), the beta List Vaults endpoint, `GET /v1/vaults`, sits under a `claude.googleapis.com` URL that contains both the project and the workspace ID:

```bash
curl https://claude.googleapis.com/v1/projects/$ANTHROPIC_GOOGLE_CLOUD_PROJECT/locations/global/workspaces/$ANTHROPIC_GOOGLE_CLOUD_WORKSPACE_ID/invoke/v1/vaults \
    -H 'anthropic-version: 2026-10-21' \
    -H 'anthropic-beta: managed-agents-2026-04-01' \
    -H "Authorization: Bearer $(gcloud auth application-default print-access-token)"
```

The location segment is `global`, and the path ends in `/invoke/v1/vaults`. Aisha's bearer token is the output of `gcloud auth application-default print-access-token`, sent alongside the `anthropic-version` and `anthropic-beta` headers.